**Q: Claude put `write_file` and `read_file` for the same path in one response. It grouped them, so running both at once must be fine, right?**

Grouping is no guarantee of that. Several `tool_use` blocks in one assistant turn tell you what Claude wants run, and the Claude API leaves the method of running them to you. Base the choice on what your tools do.

Calls might be better run one after another when the tools have side effects, share state, or have ordering requirements. A write and a read on the same file touch all three, so running them in the order they appear is the sensible choice. Save concurrency for independent, read-only operations, where it is usually safe and lowers latency. Sequential or concurrent, all the `tool_result` blocks still go back together in the next user message.